**Five routes for working with threads over HTTP**

A ferry operator's backend calls Claude Managed Agents (beta) with plain HTTP requests through an internal gateway, where each route and method has to be registered. A coordinator agent delegates timetable checks to subagents, and the engineer needs the full set of routes for inspecting and tidying them.

Every agent in a session runs in a thread, a context-isolated event stream, and the threads API offers five operations:

```
GET  /v1/sessions/{sid}/threads                  list threads
GET  /v1/sessions/{sid}/threads/{tid}            retrieve one
POST /v1/sessions/{sid}/threads/{tid}/archive    archive
GET  /v1/sessions/{sid}/threads/{tid}/events     list its events
GET  /v1/sessions/{sid}/threads/{tid}/stream     stream its events
```

Four are `GET` requests, and archive is the single `POST`, so the gateway needs that method on one route only. These requests belong to the `managed-agents-2026-04-01` beta. The SDK sets that header automatically on its `client.beta.sessions` calls, and multiagent use requires no additional header.